**An empty list that isn't a failure**

A public library's cataloguing assistant flags a run as broken because a field named `content` came back as `[]` after Claude listed a folder.

The developer is reading the wrong field. In the Claude API's code execution tool, a shell command goes through the `bash_code_execution` sub-tool with input such as `{"command": "ls -la | head -5"}`. Inside the `bash_code_execution_tool_result` block, the outcome has this shape:

```json
{
  "type": "bash_code_execution_result",
  "stdout": "total 24\n...",
  "stderr": "",
  "return_code": 0,
  "content": []
}
```

Printed output lives in `stdout`, and error messages appear in `stderr`. Success is judged by `return_code`, which is 0 on success and non-zero on failure. The inner `content` list only holds captured files, meaning those the command left in its output directory, `$OUTPUT_DIR`. A plain listing leaves none, so the list is empty.